Token counting covers tools as well as the rest of a prompt: it estimates the input tokens of a Claude API request with its tools included. Anthropic publishes per-model sizes for the tool use system prompt, the prompt that the API adds automatically when tools are provided, but that list does not include every model. Token counting is not limited to the list and also works for models that have no published count.